A veterinary clinic's software drafts take-home care sheets with the Claude API. Its developer has always typed the first heading of the sheet into Claude's side of the conversation so that the rest follows the layout, and she now plans to move to a Claude 4.6 model.

That habit is called prefilling: writing the start of the `Assistant` turn yourself. Prefilling is not supported on Claude 4.6 and later models or on Claude Mythos Preview, so the migration needs a replacement. There are two. Structured outputs, the feature for JSON that follows a schema, can be used on models that support it. Otherwise, the formatting instructions go in the system prompt:

```text
Begin every care sheet with the line "CARE SHEET".
Then write the sections Medication, Feeding and Follow-up, in that order.
Write no introduction.
```